A book-club discussion bot summarizes its chat every ten messages, whether those messages are one line or one page. The developer wants the decision tied to actual size.

Anthropic's example loop for keep-tail compaction measures tokens. This Claude API beta (header `compact-2026-09-04`, select models) summarizes older turns and resends recent ones verbatim. After each reply, the Python loop checks:

```python
conversation_tokens = response.usage.input_tokens + response.usage.output_tokens
if conversation_tokens > COMPACT_AT_TOKENS and KEEP_TURNS < turn < len(QUESTIONS):
    split = -2 * KEEP_TURNS
    older, recent = history[:split], history[split:]
```

Output tokens count because the next request sends that reply too. `COMPACT_AT_TOKENS` belongs near the real input budget; the example uses 2000 so that a short conversation compacts. `turn` is the current turn number and `QUESTIONS` is the example's list of prompts. `KEEP_TURNS < turn` requires more turns than are kept, so the older part is never empty.